**Branching on the reason a project tags call was rejected**

An error handler for the beta project tags endpoints of the Claude Admin API often needs more than the status, because several different problems share `400`. Responses follow the standard error shape, as in this rejection of an undefined tag key:

```json
{"type": "error", "error": {"type": "invalid_request_error", "message": "tags: every key must name a tag key defined in claude.ai's settings", "details": {"error_code": "unknown_tag_key"}}, "request_id": "req_018EeWyXxfu5pfWkrYcMdjWG"}
```

A fallback path is still required, as `404` responses and most other errors omit `details`. For many `400` and `403` responses, the cause is at `error.details.error_code`.